**Q: When the clinical trial protocol skill writes the abbreviations list, does it just paste in a standard glossary?**

No. Step 4 of the clinical trial protocol skill in Anthropic's life-sciences GitHub repository (`04-protocol-operations.md`) handles this under Section 10.14, Abbreviations. Claude is told to generate a comprehensive list, in alphabetical order, of every abbreviation that appears in the protocol being drafted, with a target length of about 30 lines. The required format is:

```
Abbreviation | Full Term
```

The skill does supply an example list, with entries such as AE for Adverse Event and RCT for Randomized Controlled Trial. That list is only a starting point, because the instruction is to generate a complete list specific to the protocol at hand.